**What to send when reporting a Claude apps gateway problem**

Four items belong in a report about a fault in Claude apps gateway itself. They are the stderr output from the time of the problem, the `gateway.yaml` configuration file stripped of secrets, a description of recent changes, and the gateway version. Before anything goes into a public issue, check and redact the stderr, because it carries audit events and the audit log identifies developers. The version can be read from the landing page at `/`, or from the `/managed/settings` response header named `x-cc-gateway-version`.